**Hydrating context through the user turn, tools or compaction**

Context hydration and role consistency describe one former use of prefill, a partial assistant message for Claude to continue: periodically ensuring refreshed or injected context. Claude 4.6 and later models and Claude Mythos Preview return a 400 error for last-turn prefill. In very long conversations, the same reminders go into the user turn. More complex agentic systems have two further options to consider. They can hydrate through tools, exposing or encouraging tools that contain context according to heuristics such as number of turns, or they can hydrate during context compaction.